`ccr_agent_proxy_rule_deleted` is the Claude Compliance API activity recording that an agent proxy rule was deleted. Such a rule decides what happens to a session's outbound requests that match it. The activity, returned by `GET /v1/compliance/activities`, carries `rule_id` for the deleted rule (e.g. "apr_01HX...") and `profile_id` for the agent proxy profile it belonged to (e.g. "capp_01HX..."). It also has the boolean `deleted_with_profile` and the optional `cascade_trigger_credential_id`, which describe how the deletion came about.